**Q: I'm on Windows and somebody told me Claude Code only runs there if you set up WSL first. True?**

That's not correct. On Windows, Claude Code works either natively or inside WSL, so WSL is one option and not a requirement. If you already develop inside WSL you can use Claude Code there, and if you don't, you can run it natively.

The full platform list for Claude Code is:

- macOS
- Windows (natively or inside WSL)
- Linux

A team with a mix of Mac, Windows and Linux machines can therefore all use Claude Code, the terminal-based coding assistant, whichever of those development environments each person has.